**Q: I've got a reminder that tells Claude Fable 5.1 to batch tool calls. Where in the conversation does it go, and how often?**

Send it every time you return tool results, directly after the user message that carries them. Make it a turn-scoped system message, a `role: "system"` entry that the API clears once a later user message exists. In Python:

```python
BATCH_NUDGE = (
    "First privately list what you need next; then request every item "
    "that doesn't depend on another's result in this one response."
)
messages.append({"role": "user", "content": tool_results})
messages.append(
    {"role": "system", "content": BATCH_NUDGE, "clear_at": "next_user_message"}
)
```

Here `messages` is the conversation history and `tool_results` is the turn's list of `tool_result` blocks. Turn-scoped system messages are in beta, so the request needs the `mid-conversation-system-clear-at-2026-08-21` header.